**When Claude calls tools less often than expected**

Suppose an application gives Claude Opus 5.6 a set of tools through the Claude API, and the model replies directly on requests where the developer wanted a tool call. The boundary between calling a tool and answering directly can be moved with wording. `"Use the tools to investigate before responding."` is a gentle nudge that raises tool use, and `"Always call a tool first before responding."` is a firmer form with a greater push. Either sentence belongs in the system prompt, which steers tool triggering while `tool_choice` remains at its default, `{"type": "auto"}`.